The Control Plane plugin for Claude offers two starting points for an app, according to its marketplace listing. In the first, the user describes the app, and Claude writes it, builds it, and deploys it to a live HTTPS URL. In the second, Claude builds the app from a repository that the user keeps on GitHub or GitLab.